`.thinking(...)` and `.output_config(...)` are independent setters on `MessageCreateParams` in the Claude API's beta Rust SDK, and they can be chained on one request. The first takes the extended thinking configuration, here adaptive with summarized display. The second takes an `OutputConfig` holding the effort level, here high. The thinking and effort settings that a request may use depend on the model.

```rust
let params = params
    .thinking(ThinkingConfigAdaptive::new().display(ThinkingDisplayMode::Summarized))
    .output_config(OutputConfig::new().effort(EffortLevel::High));
```